**Reference card: the five decision rules of a measured Claude API latency search**

Five rules are fixed before any comparison when many latency changes to a Claude API workload are weighed on an eval. Terms: a *configuration* is one combination of model, effort and thinking; the *baseline* is the current setup; *noise* is the gap between two side-by-side runs of the baseline.

| Rule | What it fixes |
|---|---|
| 1 | The wait and the percentile |
| 2 | What clears the quality bar, with its number |
| 3 | The cost limit per task |
| 4 | What counts as a difference in seconds |
| 5 | How a tie is settled |

Rules 3, 4 and 5 work together when candidates finish close to one another.

**Rule 3, cost.** The limit applies to whole configurations. Noise is allowed for: a cost per task that lands within the noise of the limit is treated as inside it. The search also picks a best result at no more than today's cost, and that phrase is interpreted with the same allowance.

**Rule 4, seconds.** The test for a difference is chosen ahead of time. Rule 4 also covers the quick first pass by recording its subset of tasks and the margin under the quality bar at which a configuration is dropped. The quality noise plus a few points is an example of such a margin.

**Rule 5, ties.** This rule depends on rule 4, because a tie means that rule 4's test cannot separate the configurations. Break it in this order:

1. Higher quality.
2. Lower cost.
3. Fewer changes from the baseline.